Hiro, a contractor, inherits a Claude Code mod whose job is to turn away other mods before they load. He copies a test file from an ordinary mod project as a starting point. Reading it over, he wonders whether his gatekeeper will load first in the test, as it should.

It won't in that file. When a test file for `claude plugin test` doesn't call `tier`, the test kit loads the mod under test as the `user` tier. A tier is a mod's place in the order mods run in.

Hiro's mod is a policy mod, the kind an organization lists in `prependPlugins`. Its test calls `tier('prepend')` once at the top of the file, which loads the policy mod ahead of every other mod:

```typescript
import { expect, test, tier } from 'claude-code/testing'

// Load the mod under test ahead of every other mod
tier('prepend')
```